**The cloud browser (beta) in Claude**

The cloud browser is a beta browsing option in Claude that you may have on Pro, Max, and Ultra plans. It comes in addition to two other options: the built-in browser, which is included with Claude Desktop and opens beside the conversation, and Claude in Chrome, an extension that lets Claude work in your own Chrome browser.